**A colleague told me the Wealthbox plugin for Claude comes with five skills. Is that the right count, and what are they called?**

Five is correct. The Wealthbox plugin, which brings advisor workflows for Wealthbox CRM to Claude, includes these skills:

- `document-recommendation-suitability`, for recommendation and suitability records
- `identify-clients-affected-by-change`, for finding the clients or prospects likely to be affected by an external change
- `manage-client-service-request`, for tracking client service requests
- `orchestrate-onboarding-data`, for building a verified onboarding data set
- `prepare-client-meeting`, for briefings ahead of client or prospect meetings

Each skill matches one of the five workflows that the plugin's Claude marketplace listing describes.